**Our small charity just got Claude and I've been made the admin. Is there some kind of roadmap for rolling it out, or do I just hand out logins?**

There is a roadmap. Anthropic's Claude for nonprofits partnership success guide for admins organizes a launch into four phases. Foundation covers technical setup and access. Activation is about your first users and early wins. Acceleration deals with scaling and integration, and Expansion turns to advanced use cases and impact. The framework is flexible and self-paced, so your team moves through the phases at whatever speed works for it. User management and technical configuration, including getting people access, belong to Foundation, the first of the four phases.